At an architecture firm, central IT never hands out roots. Project teams receive a subordinate signer that chains up to the firm's main one. A developer who wants Claude to search the drawing archive plans to upload that subordinate and see whether it is accepted.

Acceptance would mislead here. The subordinate is an intermediate certificate authority (CA), and an MCP tunnel in Claude Enterprise takes an intermediate CA at upload with no error message. The trouble appears afterward: if the tunnel has no other CA, each request fails. An intermediate doesn't meet the type requirement, which calls for a private, self-signed root.

Rather than testing the upload, the developer should ask IT for a separate self-signed root that is private and dedicated to the tunnel, and add that one as the CA.